A developer takes over a university's course catalog integration, which an earlier team connected to Claude with an MCP tunnel in Claude Enterprise. Needing a credential for the tunnel client, he asks an Owner to open the tunnel's page under **Organization settings > Tunnels** in claude.ai. The **Connect tokens** section isn't there.

A page without that section belongs to a tunnel from the research preview. A **Beta** badge or **Beta token** on the page marks a research preview tunnel too. The fix for the missing section is the procedure called Upgrading from research preview.

The installed release also matters before he tries other repairs. For a research preview tunnel in claude.ai, the standard tunnel troubleshooting steps apply only on release 3.0.0 or later. On an earlier release, he follows the upgrade or contacts the Anthropic account team.